**Reading the outer layer of the legacy usage report**

Code that parses an organization's Messages API usage needs the usage itself, a flag for whether the results continue, and a way to continue them. The Claude API's legacy report supplies these as an array of time buckets named `data`, a boolean named `has_more`, and a cursor string named `next_page`. Once `has_more` is false, the cursor is `null`. Together the three fields make up the 200 response of Get Messages Usage Report at `GET /v1/organizations/usage_report/messages`. For new code, the Usage and Cost Analytics API offers `GET /v1/organizations/analytics/usage`.